"Something went wrong in that session" is all that a developer of a customer-onboarding bot usually hears. She wants to know which act was risky, see the evidence, and learn where to change things.

Risk detection in self-hosted Claude Managed Agents reports this as findings. A finding is one risky act in a session. It carries excerpts from the transcript and a type of risk, such as **Followed a prompt injection**. Most findings, though not all, add a recommended fix with a link to the page where you make it. Examples include:

- **Agent:** turn off tools that the agent doesn't need, or change a tool's permission.
- **Vault:** move a secret into a vault, or replace the secret.
- **Memory store:** edit or remove a memory.

She can read the excerpt, confirm what happened, and follow the link to the right page.